`linkedin-document-carousel-outline` is one of the skills in the LinkedIn Posts Skills - Automations.app plugin on the Claude marketplace. It prepares an outline, slide by slide, for a LinkedIn document post or a PDF carousel. According to the listing, the outline conveys one useful professional concept and uses accessible text and evidence.